Building a SQL query, an API request, a pipeline or a regex falls under data and query building. That work can be done visually in a playground, an HTML file where controls drive a live preview and a prompt can be copied out. Among the templates that come with the Playground plugin in Anthropic's claude-plugins-official repository, the one for this purpose is data-explorer.